**Q: I allowed a host by name in a Claude Tag Bundle. I assume sessions can now POST to it, and that nothing that worked before will break. Correct?**

Neither assumption holds by default. A Bundle Domain, the entry in a Claude Tag Bundle that allows or blocks requests, covers only three HTTP methods by default when it allows a named host: `GET`, `HEAD`, and `OPTIONS`. `POST` is not among them.

The allow entry can also take something away. Allowing a named host stops other methods that only the environment allowed. If `POST` requests to that host were going through solely because the environment allowed them, an allow entry with the default methods stops them. Entries like this are created with Create Bundle Domain:

```
POST /v1/organizations/claude_tag/bundles/{bundle_id}/domains
```